**My shell has `ANTHROPIC_*` variables exported. Compose has its own `.env`, so those can't affect my self-hosted Claude Managed Agents server, can they?**

They can. Your shell's values of `ANTHROPIC_BASE_URL`, `ANTHROPIC_API_KEY` and `ANTHROPIC_AUTH_TOKEN` can reach the server through `docker compose` commands. For example, if you run `docker compose up` in a terminal whose base URL and key point the `ant` CLI at your own server, Compose passes those variables along, and the server calls itself instead of the Claude API. To keep the shell's values out, put an `env -u` prefix in front of each `docker compose` command:

```bash
env -u ANTHROPIC_BASE_URL -u ANTHROPIC_API_KEY -u ANTHROPIC_AUTH_TOKEN docker compose up --build -d
```

When working by hand, also keep one terminal for Compose and a second for `ant`.